All the pieces of a school cafeteria menu planner are on the table: a connected MCP server for ingredient stock, and a Go slice holding its tools, each already wrapped with `mcp.NewBetaTool`. What remains is getting Claude to use them in an automatic loop.

In the Anthropic Go SDK, converted MCP tools are ordinary `anthropic.BetaTool` values, so the `[]anthropic.BetaTool` slice goes straight into the beta tool runner's constructor:

```go
params := anthropic.BetaMessageNewParams{
    Model:     "claude-opus-5-6",
    MaxTokens: 16000,
    Messages: []anthropic.BetaMessageParam{
        anthropic.NewBetaUserMessage(anthropic.NewBetaTextBlock("Plan Monday's lunch from what is in stock.")),
    },
}
runner := client.Beta.Messages.NewToolRunner(tools, anthropic.BetaToolRunnerParams{BetaMessageNewParams: params, MaxIterations: 5})
```

The first argument is the tool slice. The second is a `BetaToolRunnerParams` carrying the message request in `BetaMessageNewParams` and a `MaxIterations` value, 5 in this example. Calling `runner.RunToCompletion(ctx)` then runs until Claude's final response, and the MCP session must remain open throughout.